`platform_federated_authentication` is an activity type in the Claude Compliance API feed, served by `GET /v1/compliance/activities`. It covers two kinds of attempt. In one, a federated workload identity tries to exchange an OIDC token for Anthropic API credentials. In the other, an OAuth app tries to authenticate with a token from its identity provider. The activity records the attempt itself, and its optional `status` object reports whether the exchange succeeded or was denied.